**Q: My PNG is just under 10MB on disk, and I heard Claude takes images up to 10MB. So I'm safe, right?**

Not necessarily. The Claude API allows at most 10MB per image, but that size is measured after base64 encoding, not on the original file. Base64 is the text encoding used to embed image data in a message, so the number to check is the size of the encoded result. In Python you can produce it like this and then measure `image_bytes`:

```python
import base64

with open("image.png", "rb") as f:
    image_bytes = base64.standard_b64encode(f.read()).decode("utf-8")
```

If the encoded data exceeds 10MB, shrink the image before sending it. The limit applies to each image individually.